At a warehouse robotics company, a merged pull request to a team manifest is supposed to be the single trigger for granting tools. Claude's access in Slack is the exception: someone still arranges it by hand, and nobody removes it when a team disbands.

Claude Tag Bundles cover both directions. A Bundle is a named set of access, such as repositories, plugins and credentials, that is attached to a Slack channel or workspace. Bundles suit granting teams their tools from a pipeline and taking back access given earlier: the pipeline attaches a Bundle when a team appears in the manifest and detaches it when the team leaves. Detaching removes one attachment, and Claude keeps the access through any other, such as one on the workspace.

The Claude Tag API is in beta for Claude Enterprise organizations only. An organization that already uses Terraform can manage Claude Tag with Terraform.